Someone asking a Claude-powered support agent about an order may click to another page midway and come back afterward. The conversation stays continuous if the service still holds what was said before the user left. Developers who wrap their chatbot code in an HTTP service, for example with Flask or FastAPI, can build this in. Among the service's possible characteristics, the one that covers this behavior is context retention.